A single call that reads typed tool input exists on only one of the two tool-use blocks compared here, both from the Anthropic Java SDK for the Claude API. Code handling a non-beta `ToolUseBlock` has to chain `._input()` and `.convert(...)`, since that class offers no `.input()`. The one-step form belongs to the beta class, `BetaToolUseBlock`.

```java
toolUse._input().convert(MyInput.class);  // ToolUseBlock, non-beta
betaToolUse.input(MyInput.class);         // BetaToolUseBlock, beta
```